**When a mod's link shows up as plain text outside the terminal**

A link drawn by a Claude Code mod can work in the terminal yet appear as ordinary text in the Desktop app or the VS Code extension. Those two apps set rules for the `href` prop of the `Link` element that the terminal does not. Only `https:` addresses and `http://localhost` addresses qualify. A literal `@` disqualifies the URL and has to become `%40` in the path or query. The string also has to match the output of `new URL(href).href`, with one tolerance: the `/` after the host may be left off.

```javascript
// '@' written as %40
Link({ href: 'https://example.com/%40team', label: 'Team page' })
```